**Retrospective: moving a Java service off per-request agent creation**

*Product: Claude Managed Agents (beta namespace of the Anthropic Java SDK)*

**Background.** A team built a ticket-triage service from a prototype that created an agent and a session in the same method. That method became the production HTTP handler, so each incoming ticket triggered `client.beta().agents().create()` before any work began.

**What was wrong.** Managed Agents treats an agent as a persistent object that is created once and referenced by ID from then on. The handler discarded each returned ID and made a new agent with an identical definition. In production, the create call is a setup task and has no place in the request path.

**First fix.** The team ran agent creation once as a setup step and saved the ID that came back. The handler kept a single Managed Agents call, `client.beta().sessions().create`, and passed the saved ID to it for every ticket.

**Second fix.** Creating agents from code is intended for situations that require programmatic provisioning, and this service had no such requirement. The team adopted the recommended practice: the agent and its environment were written as files, committed to version control, and synced with the Anthropic CLI:

```
ant apply
```

**Resulting ownership.** The `ant` CLI now handles the control plane, meaning that it creates and updates the agent and the environment. The Java service handles the data plane, meaning that it runs sessions against the stored agent ID. A change to the agent's definition is an edit to a file followed by `ant apply`.